Farida owns her startup's Claude Team organization. A backend developer mentions that his personal GitHub account, full of hobby projects, ended up linked to it. Farida wants that connection gone and needs to know whose job the removal is.

For a personal account, the usual path runs through its owner. The developer uninstalls the Claude GitHub App from his account, and that ends the link to the Claude organization.

Farida can act herself only under one condition. If her organization limits which accounts can be linked, using the setting **Only allowed accounts can be linked**, then linked personal accounts become visible to her on the Git providers page at claude.ai/admin-settings/source-control. As an Owner she can unlink them there without waiting for the developer. That setting is off by default, so until she limits linking, she asks him to uninstall the app.